**I'm new to this. What will be inside the Excel file that `/comps` produces?**

The `/comps` command in Anthropic's anthropics/financial-services repository tells Claude to generate an Excel file for the comparable company analysis with five components. A header block gives the analysis title, the companies, the date and the units. An Operating Statistics & Financial Metrics section holds figures such as revenue and margins. A Valuation Multiples section holds ratios such as EV/EBITDA and P/E. Each metric gets a statistical summary. Finally, a notes section documents the sources and the methodology behind the analysis.